The Enable computer use toggle in the Claude Desktop app switches on computer use, the beta capability that lets Claude click, type and navigate your apps from Claude Cowork or Claude Code. Look for it in the Computer use section under Settings > Capabilities. If that section isn't there, go to Settings > System and look under This computer. Computer use is available on Pro, Max, and Ultra plans, on macOS and Windows.